**Q: We're leaving Claude Enterprise to run Claude Desktop through our own cloud provider. What lands on my plate as admin, and where do I manage it?**

That setup is called Claude Desktop on 3P (third-party provider), and it makes you responsible for the cloud account, device configuration, cost controls, and monitoring. You manage settings in one of three places: the web-based Enterprise Admin Console, an MDM profile, or a bootstrap server.

Identity work depends on that choice. In the console you add users and groups, connect SSO and SCIM, and set permission policies for each group. With MDM or a bootstrap server, access is handled through those tools together with your cloud provider's identity tools.